**sec-default and the sign-in at launch**

`sec-default` is the built-in Claude Code mod that keeps an organization's settings and policy out of reach of the plugins a person installs. One thing that can seat it in the plugin chain is a Team or Enterprise plan. How a person signs in before launching Claude Code is theirs to decide, so a seat resting on the plan alone follows the sign-in at the next launch. Managed settings on the machine are what hold the mod in its seat.